**Chatty question, sorry. Claude answered with `mkdir out` and then `cd out && touch log.txt` as two bash calls in the same response. Do I send back a message per command?**

Send one message for both. The Claude API allows several `tool_use` blocks in a single response, which is called parallel tool use. For the bash tool, your application runs those commands in the order they appear, all within the same bash session, and then returns every result in one `user` message.

Your example shows why order counts: the second command needs the directory that the first one creates. Run `mkdir out`, then run the second command in that same shell, and put both `tool_result` blocks into a single `user` message.